**User uploaded a document full of reference links. How do I get the agent to fetch one?**

Copy the URL into the text of a user message. The `web_fetch` tool in Claude Managed Agents (beta) opens only URLs that have already appeared in the session through an accepted source, and a file attached to a user message isn't one, even though the message text is. Two other tempting places fail as well. A URL in the system prompt doesn't count, and neither does one in the agent's configuration, including an entry in the tool's `allowed_domains` list. Once the URL is in the message text, it still has to pass the domain restrictions you've set on `web_fetch`.